A contractor scanned a paper permit application and asked Claude to complete it. The field positions were measured in pixels from page images and have passed validation. The remaining question is which command writes the text onto a PDF with no fillable fields, and whether it must be told that the positions are pixels.

In the pdf skill of Anthropic's anthropics/skills repository, the FORMS.md guide gives this command for non-fillable forms:

`python scripts/fill_pdf_form_with_annotations.py <input.pdf> fields.json <output.pdf>`

Its arguments are the original PDF, the fields.json file describing positions and text, and the output path. The script auto-detects the coordinate system and handles conversion. In fields.json, `pdf_width`/`pdf_height` signal PDF coordinates, while `image_width`/`image_height` signal image coordinates, as with the contractor's scan.